Renée owns the IT help channel at a hotel group, where Claude Tag gives requests their first response. This week she notices two misses in opposite directions. Claude answered a request for admin rights that should have come to her, and it sent her a Wi-Fi question that the policy already covered.

The fix for both is the same. In each thread, the owner says what went wrong and asks Claude to update its memory for the channel, the place where Claude keeps that channel's instructions. In the first thread Renée writes that admin rights requests go to her and asks Claude to update its memory. In the second she says that Claude can answer such Wi-Fi questions from the policy and makes the same request. Claude applies each correction to later requests.